**From statement to handoff: the order of work**

In Anthropic's Claude for Financial Advisors plugin, the prospect-intake skill moves a prospect's files through a fixed sequence once they have been found or uploaded.

**First, the files go out together.** Claude is told to hand every file to its own `statement-extract` subagent at once. The skill explains that reading statements in sequence is its slowest part and slows further with a bigger pile, when the advisor's wait is already longest.

**Second, records come back.** Each subagent was given one file path plus the prospect's name. What it returns is a normalized record of that file's accounts, with data-quality flags attached and inferred-vs-read marking complete.

**Third, Claude reads a template before writing each output.** The templates are in the skill's `templates/` folder, such as `templates/analyst-handoff-template.md`. Their section headings and line labels are kept as written, and every field is filled. Data that appeared on no file is entered as "— not shown on file provided" instead of being left blank.

**Fourth, three markdown files are written to the working folder:** `prospect-summary.md` (A), `analyst-handoff.md` (B) and `what-to-expect.md` (C).

**Fifth, the internal handoff carries the detail to the firm's analyst team.** Per-Account Line Items holds account type and custodian, holdings with shares or units, value, cost basis, fees, statement date and restrictions. Data Quality Flags lists problems per account or line item. Inferred vs. Read marks inferred figures as inferred and figures from a prior conversation as from that conversation, with all others read-off-file by default.